A chat bot at a travel agency posts plugin check results to the engineering channel. It looks each result code up in a hand-written table, and it crashes the morning a code arrives that the table lacks.

The codes come from marketplace validation in the Plugins API for Claude Enterprise organizations, through the `validate_repository` and `validate_archive` endpoints. New codes might be added, so the bot needs a fallback, and the location of the code in the report supplies one. An unknown value in `manifest_error_code` means the content could not be validated. On a `plugin_errors` entry, an unknown `error_code` means a synchronization would skip that plugin. When the unfamiliar code sits on a warning in `plugin_warnings`, validation found no reason to skip the plugin.

With those three default messages, the bot can print the raw code alongside the right meaning and keep running.